**Q: I've used Scribe's immediate endpoint for short files. For a pile of long recordings I assume I submit a job instead and then either poll it or get a webhook. Have I got that right?**

You have. What you describe is batch mode in Zoom AI Services Scribe. According to the Scribe Transcription Pipeline use case in the partner-built Zoom plugin for Claude (anthropics/knowledge-work-plugins), batch mode is for long recordings or many files, and it uses this endpoint:

```text
POST /aiservices/scribe/jobs
```

The plugin says to monitor the job with polling or with webhook notifications. It also lists expired S3 credentials as a common failure point for batch jobs, so check those if your files live in S3.